The owner of a landscaping firm suspects one estimator is buried while another has slack. She wants to know what is late across the team and what each person is carrying in GoHighLevel.

The find-tasks skill, part of the Task Manager for GoHighLevel plugin in the Claude marketplace, searches GoHighLevel tasks that are open, overdue or done. The search can go by owner, customer, date or words, and the skill shows who has how much to do. Its description says it is for questions like which tasks are open or late, or what a colleague is working on. She can ask about overdue work and then compare the two estimators' loads.